**Q: We block Sentry at the firewall, so Claude Desktop's crash reports never leave our network, correct?**

That no longer holds for newer versions. Starting with 18.19841.0, Claude Desktop on third-party (3P) sends the app's crash and error reports to `claude.ai`, so a block on the Sentry hosts doesn't stop them. The way to stop the reports is to set `disableEssentialTelemetry` to `true`.

Sentry still matters for older installs. Versions before 18.19841.0 deliver their reports to `sentry.io`, `*.sentry.io`, and `*.ingest.us.sentry.io`. If you leave essential telemetry on in a fleet with mixed versions, keep those three Sentry entries allowed until every device has updated.